**Decision guide: do you need `/ip-legal:matter-workspace`?**

The matter-workspace skill belongs to the ip-legal plugin in Anthropic's claude-for-legal repository. It manages matter workspaces, each of which separates one client's or engagement's context from all others. The feature is off by default, so the first question is whether your practice calls for it.

*If you work in-house:* you run at practice level only and do not need the command. The skill's first instruction has Claude read the practice profile at `~/.claude/plugins/config/claude-for-legal/ip-legal/CLAUDE.md` and check its `## Matter workspaces` section. When `Enabled` is `✗`, the skill tells Claude not to run it and not to raise an error, since the disabled state is the expected one for in-house users. Claude is to explain that workspaces are off.

*If you are in private practice with many clients (solo, small firm or large firm):* the skill is meant for you, because context from one matter must not leak into another. It also helps when a substantive skill has to know which matter it is working in. Workspaces turn on for private-practice users at cold-start, the interview that writes the practice profile.

*If you serve several clients but workspaces are off:* the skill has Claude suggest re-running the interview and selecting a private-practice setting:

```
/ip-legal:cold-start-interview --redo
```

Editing the `## Matter workspaces` section of the practice-level CLAUDE.md is the other way to turn them on.

*Once workspaces are enabled:* the skill directs Claude to dispatch on the first token of `$ARGUMENTS`, which names the subcommand, and to show you what changed and confirm before writing.